An infrastructure engineer at a logistics company writes a job that sets up tunnels for the company's MCP servers, rotates their tokens and retires old ones. The job signs in through an identity provider, and he needs to know which permission to give it.

In Workload Identity Federation, a federation rule's `oauth_scope` decides which endpoints the minted access token can call. The scope for this job is `workspace:manage_tunnels`, which grants the MCP tunnels API. With it the token can:

- create, list, get and archive tunnels
- register and archive CA certificates
- reveal and rotate the tunnel token

If he creates the rule from the create-tunnel modal window in the Claude Console, that window locks the scope to `workspace:manage_tunnels`. Requests to endpoints outside the scope return HTTP 403.